Already signed in to her practice software, a physiotherapy clinic owner suggests that Claude simply connect through the account open on her screen. The build-connector skill in Anthropic's Small Business plugin steers Claude away from that shortcut. It lists using the owner's own username and password, or their personal OAuth session, as a mistake. The reason is revocation: access tied to the owner's personal login can't be revoked later without locking the owner out of their own account. Where the platform supports it, the skill tells Claude to create a dedicated integration user for the connector, or a scoped token tied to such a user. With that arrangement, the clinic owner can later cut off the connector's access without touching her own login.